**When a classic Claude project's knowledge gets too large**

*My project's uploaded files are getting close to the context limit. I assumed I'd have to start removing things. Is there a setting for more room?*

On a paid plan, the expansion happens by itself. As a classic project's knowledge nears context limits, Claude automatically turns on Retrieval Augmented Generation (RAG) mode. That raises capacity by up to 10x while maintaining response quality.

The condition is your plan. Enhanced project knowledge with RAG is available only on Pro, Max, Ultra, Team, and Enterprise. Free accounts can use projects, but they don't get this expanded capacity.